# Managed Agents resources in the Anthropic Terraform provider: lifetime and destruction

Eight resource types in the Anthropic Terraform provider set up Claude Managed Agents. They live in whichever workspace the provider acts in. You create each one once, and it persists from one session to the next.

`terraform destroy` treats these types in two different ways. Two of them are archived, and the archive is permanent. The other six are deleted.

| Resource type | Effect of `terraform destroy` |
| --- | --- |
| `anthropic_beta_agent` | Permanently archives the agent, along with its deployments |
| `anthropic_beta_deployment` | Permanently archives the deployment, ending its schedule |
| `anthropic_beta_environment` | Deletes the environment |
| `anthropic_beta_vault` | Deletes the vault |
| `anthropic_beta_vault_credential` | Deletes the credential |
| `anthropic_skill` | Deletes the skill and every version of it |
| `anthropic_beta_memory_store` | Deletes the store, unless the store is archived |
| `anthropic_beta_memory` | Deletes the document |

The first row reaches further than the resource it names, because an agent takes its deployments with it. A deployment that should survive has to be moved to a new agent before the old agent is destroyed. Some resources in the provider also have deletion protection, which is on by default. While it is on, `terraform destroy` stops with an error and does none of the above.

Seven of the eight names contain `beta_`, which marks a type that calls a beta API. When every call to such an API needs a beta header, the provider sends that header without being asked. Other headers are up to you. If a single argument depends on an additional beta header, list that header in the type's `betas` argument, provided the type has one.